Someone left out of the university's single sign-on (SSO) application can still get into a Free, Pro, or Team Claude account that uses their university email, under one condition: the Claude for Education account must not have "Enforce SSO for Claude.ai" turned on. While that setting stays off, the way in for this person is the option labeled "Continue with email".